After a merger, two airline maintenance teams share one manual-lookup assistant, yet one reaches Claude through Microsoft Foundry and the other through Amazon Bedrock. The lead developer wants cited answers on both sides without writing a separate footnoting scheme for either.

Search results, the `search_result` content blocks that let Claude cite a developer's own documents by the `source` and `title` supplied, are available on both. The feature is stable on each of these platforms:

- Claude API
- Amazon Bedrock
- Amazon Bedrock (bedrock-runtime)
- Claude Platform on AWS
- Claude Models on Google Cloud (Anthropic managed)
- Claude Models on Google Cloud (Google managed)
- Microsoft Foundry

Both teams can therefore send manual excerpts as `search_result` blocks with `"citations": {"enabled": true}`. The feature is also eligible for zero data retention (ZDR), with the exception that restrictions apply to Covered Models.